A veterinary lab's developer, Oksana, has an assistant that started two slow sample lookups and then paused for them. One lookup has now finished, and she is unsure what to send back to Claude and how to label it.

The pause was a `wait` call from the wait tool (`WaitTool20261101`) in the Claude Messages API, which the model calls when it has nothing to do until a running tool call has a result. Oksana's next request carries two kinds of `tool_result`. First, the `wait` call gets a `tool_result` of its own. Second, each ready result goes in as a `tool_result` with the `tool_use_id` of the call that it belongs to.

So the finished lookup's result carries the `tool_use_id` of that lookup call, and the answer to `wait` is sent separately in the same request.